# Dialogue: two engineers pick a cloud for a Claude Fable 5.2 agent

**Priya:** We have accounts on AWS and Google Cloud. Does either one rule out `claude-fable-5-2`?

**Tomás:** No. At the November 9, 2026 launch, Claude Fable 5.2 was on Amazon Bedrock through `bedrock-runtime`, Claude Platform on AWS, and Claude Models on Google Cloud in both the Anthropic managed and Google managed versions. It was also on the Claude API and Claude in Microsoft Foundry.

**Priya:** We want fast mode as well.

**Tomás:** That list was shorter. Fast mode for Claude Fable 5.2 and Claude Mythos 5.2, also launched November 9, gave up to 2.5x faster output at premium pricing. It worked in Messages API requests on the Claude API, both Google Cloud versions, and Microsoft Foundry as a separate deployment. Neither AWS option was listed.

**Priya:** What about message threads, where the API keeps the conversation and we send only new messages?

**Tomás:** That beta started November 2, 2026, with the `message-threads-2026-08-12` header. It reached the Claude API, Claude Platform on AWS, the Anthropic managed Google Cloud version, and Claude in Microsoft Foundry. The Google managed version and Bedrock weren't on the list.

**Priya:** So of our two clouds, only Claude Models on Google Cloud (Anthropic managed) appeared on all three lists.

**Tomás:** Right, with one cost. Our agent uses `computer_20251124`. On Claude Fable 5.2 and Claude Mythos 5.2, that tool returned a 400 error everywhere except Amazon Bedrock, which was a break from Claude Fable 5.1. On Google Cloud we have to move to the computer use toolset first.